The Voluum plugin for Claude, which connects Claude to the Voluum performance-marketing tracking and analytics platform, lists six tools whose names begin with `create_`. They are `create_affiliate_network`, `create_campaign`, `create_custom_column`, `create_flow`, `create_integration` and `create_lander`. Each name points to one kind of Voluum object: an affiliate network, a campaign, a custom column, a flow, an integration or a lander.